A tutoring product lets a student keep chatting while the agent grades a stack of exercises in the background. The developer's accounting counts every student message as a new turn with fresh limits, and the numbers don't match what happens in the session.

With async tools in Claude Managed Agents (beta), the agent does such work through scripts, and a turn can span several messages. Unless a stop ends it, a turn lasts until no script is open. A message that the agent reads before the turn ends continues that turn, so the limits on a turn keep counting across messages.

If the student sends four questions while the grading script is open and the agent reads them, all four belong to the same turn. The developer should track turn limits across that whole stretch.